Task 5 (Report Assembly) of the initiating-coverage skill in Anthropic's financial-services repository reuses nine parts of the Task 1 company research document verbatim. They are the company description (800-1,200 words), company history (800-1,200), management bios (1,000-1,400), products & services (700-1,000), customers & GTM, meaning go-to-market (500-700), industry overview (800-1,200), competitive landscape (700-1,000), TAM analysis of the total addressable market (500-700), and risk assessment (600-900).